`ant beta:sessions connect` is a command of the ant CLI (version 1.32.0 or later) that attaches your terminal to a Claude Managed Agents session that already exists. It loads the session's transcript and then keeps following it live while the agent works. The connection is interactive: you can send the agent a message, interrupt it, or allow or deny a tool call that is waiting for approval.

```bash
ant beta:sessions connect sesn_011CZkZAtmR3yMPDzynEDxu7
```